FactSet is the data provider cited for peer company figures, and Capital IQ is the one cited for past deals, in the equity research report template of Anthropic's initiating-coverage skill. Both citations also list company filings and the estimates of the firm writing the report. The FactSet line sits beneath the trading comparables table, while the Capital IQ line sits beneath the precedent transactions table. This template ships in the equity-research vertical plugin of the anthropics/financial-services GitHub repository.